Two freelance translators share an office. One pays for Claude Pro, and the other uses a seat on a client's Enterprise plan. They notice that the panel Claude opens in their browsers is not the same, although both installed the same extension.

Their plans explain the difference. The side panel of Claude in Chrome, the extension that lets Claude read, click and navigate websites, runs as a Claude Cowork session on Pro, Max, Ultra and Team plans. On Enterprise plans it runs as a Cowork session only once it has been enabled for the organization. Where the Cowork side panel isn't enabled, users have the classic side panel, and the organization's existing settings apply to it unchanged. The second translator will keep seeing the classic version until an owner of the client's organization enables the Cowork side panel.